**Token responsibility in MCP URL mode elicitation**

URL mode elicitation lets a Model Context Protocol (MCP) server direct a user to an external URL, for example to complete an OAuth flow with a third-party service. Under specification version 2026-07-28, the MCP server is responsible for storing and managing the third-party tokens obtained this way. In other words, the server must be stateful in this case, even though elicitation with the multi round-trip requests mechanism does not otherwise require a server to maintain state about users.